**A 400 error after setting a fixed thinking budget**

A developer who tries to give Claude Sonnet 5.5 a fixed number of tokens for its reasoning gets back error code 400 with the type `invalid_request_error`. The cause is the legacy manual-budget configuration, which pairs `"type": "enabled"` with `budget_tokens`. In a Python call to `client.messages.create` with `model="claude-sonnet-5-5"`, the argument that triggers the rejection looks like this:

```python
thinking={
    "type": "enabled",  # legacy form, not accepted on claude-sonnet-5-5
    "budget_tokens": 1024,
}
```